**`max_iterations` on a Managed Agents outcome**

`max_iterations` is the field of a `user.define_outcome` event that limits the number of iterations for the outcome being defined. In the Claude Managed Agents beta its default is 3, and the highest value allowed is 20. An event that leaves the field out therefore gets 3. The event below asks for the maximum:

```json
{
  "type": "user.define_outcome",
  "description": "Build a DCF model for Costco in .xlsx",
  "rubric": { "type": "file", "file_id": "file_01..." },
  "max_iterations": 20
}
```